"Where do I set the number of proxies separately from the number of clients?" asks an engineer at a veterinary clinic chain. She is connecting Claude to the clinics' appointment tools inside a private network and expects two independent workloads in Kubernetes.

In the Helm chart for a Claude Enterprise MCP tunnel, the two parts share a pod. Every pod runs the tunnel client and the stack's proxy together. The chart uses one word, `gateway`, for those pods and also for the proxy, which is why that key covers both kinds of setting in `values.yaml`. `gateway.replicaCount`, 2 by default, sizes the install, and because each pod carries a tunnel client, it also sets how many clients run. `gateway.config.routes` holds the routes to the MCP servers, and `gateway.image` points at the proxy's image, `tunnel-gateway`.